Consider a recipe parser whose schema demands a cooking time as a string, fed a recipe that never gives one. Sending the request to Claude Opus 5.6 or Claude Sonnet 5.6 again after a schema mismatch is unlikely to change the result, so such a request is better logged or handed to a person. The same goes for inputs the schema has no way to express. Prevention happens at design time: a Claude API structured-output schema needs room for every reply, and a field that the prompt lets go missing should accept `null`.